**Comparing the two skills in the Plugin Management plugin**

The Plugin Management plugin in the Claude marketplace includes exactly two listed skills. They differ mainly in whether the job is to tailor a plugin or to make a new one.

| | `cowork-plugin-customizer` | `create-cowork-plugin` |
|---|---|---|
| Job | Customizes a Claude Code plugin | Guides the user through creating a new plugin |
| Starting point | A plugin to be tailored | From scratch |
| Stated context | A specific organization's tools and workflows | A cowork session |
| Example requests | Customize, set up, configure or tailor a plugin; adjust plugin settings | Create, build, make, develop or scaffold a plugin |

With `cowork-plugin-customizer`, the object of the work is a Claude Code plugin, and the goal is to make it fit the tools and workflows of one organization. Its description carries trigger phrases that include "customize plugin", "set up plugin", "configure plugin", "tailor plugin" and "adjust plugin settings".

For `create-cowork-plugin`, the plugin does not exist yet. The skill acts as a guide while the user produces one from nothing, and that guidance takes place in a cowork session. Its description says to use it when users want to "create a plugin, build a plugin, make a new plugin, develop a plugin, scaffold a plugin".

The verbs are the quickest way to tell the skills apart. Configuring and tailoring belong to the customizer, while building and scaffolding belong to the creation skill.